No retry follows when a cron trigger in Claude Managed Agents (beta) is rate-limited while creating its session. The scheduled deployment logs the attempt right away as a failed deployment run and waits for its next scheduled occurrence, so an hourly job would try again an hour later. Rate limits that hit API calls within an already created session are a separate matter, left to the session itself. The type recorded for the creation failure is `session_rate_limited_error`.